`bedrock-runtime` is the Amazon Bedrock endpoint for the `InvokeModel` and `Converse` APIs, and it serves Claude Opus 5.6 under this ID:

```text
global.anthropic.claude-opus-5-6
```

Applications that call `bedrock-mantle` should look at that endpoint's supported models. If Claude Opus 5.6 is absent from them, `bedrock-runtime` is the endpoint to call. Before changing endpoints, verify support for the features the application uses, such as token counting.